Kwame is a freelance-friendly editor at a regional magazine. He has put together a draft in Claude and wants a photographer, who works independently and has no place in the magazine's Claude organization, to look it over. He is unsure whether he can send it to someone outside the company at all.

He can, under one condition. Anthropic's changelog on Claude Docs, Claude Slides, and Claude Design leaving beta listed changes to artifacts and stated that "you can share with people outside your organization if your admin allows it." The admin is the person who manages the magazine's Claude organization, so external sharing depends on that person's choice rather than on Kwame's. If the admin allows it, he can share the artifact with the photographer. If the admin has not allowed it, Kwame's step is to ask the admin first.